**Extending a Python computer use agent with a second tool**

An agent built on the Claude API with `computer_toolset_20260801` can gain the bash tool, the text editor tool or a custom tool by adding it to the same `tools` array. The declaration is half of the change. The other half is in the function that processes Claude's response, which typically looks like this:

```python
def process_tool_calls(response):
    tool_results = []
    failed = False
    for block in response.content:
        if block.type != "tool_use" or block.toolset_name != "computer":
            continue
        result = {
            "type": "tool_result",
            "tool_use_id": block.id,
            "toolset_name": "computer",
        }
        if failed:
            result["content"] = "Not executed: an earlier computer action in this turn failed."
            result["is_error"] = True
        else:
            try:
                result["content"] = handle_computer_action(block.name, block.input)
            except Exception as err:
                result["content"] = f"Error: {err}"
                result["is_error"] = True
                failed = True
        tool_results.append(result)
    return tool_results
```

Here `handle_computer_action` is your own dispatcher that runs one action, and each `result` has the shape of the Python SDK's `ToolResultBlockParam`.

**What changes.** The `continue` line passes over every block that isn't a computer call. With only the computer toolset declared, no tool call is lost. Once a second tool exists, its `tool_use` blocks are ignored too, so add routing for them at that point in the function.

**What stays.** The function still walks `response.content` in order. Each computer `tool_use` block still receives exactly one `tool_result`, whether the action worked, raised an exception or was skipped. The `failed` flag stops execution, not result building.

**What surrounds it.** The agent loop sends the results back to Claude and calls the function again on the next response. For the computer toolset, the loop repeats until Claude returns no member tool calls, meaning no calls to actions such as `screenshot` or `left_click`.